**If a customer of ours gets zero data retention, that includes the user profile we created for them too, doesn't it?**

It doesn't. Zero data retention (ZDR) that you offer to end customers on Claude models doesn't cover the user profiles themselves. You send a user profile's ID on requests for an end customer, and an eligible end customer's requests can get ZDR, but the profile stays outside that coverage.

Keep the two apart when you describe ZDR to customers: eligible end customers get ZDR for their requests on the models your terms cover, and customers who aren't eligible get standard retention. For what Anthropic does with profiles, read Anthropic's documentation topic "What a user profile contains and how Anthropic uses it".